Before a team deploying Claude Enterprise picks a group structure, it should go through a six-item prerequisite check. Two items may proceed in parallel with setup, while four have to be finished first, namely one safeguard against lockout and three items without which group setup cannot go ahead. The preparation matters because the choice that follows comes first in the deployment and is the most laborious one to redo. That choice is called Structure & Identity.